A support team testing Claude as a ticket router may have its own priorities, and those might call for further axes of assessment. As a worked example, Anthropic's ticket routing guide asks two questions of the classifier: does the predicted intent equal the known intent, and what does each API call cost given its tokens? The metrics that answer them are accuracy and cost per classification.